Someone who wants to handle email marketing from inside Claude, from designing a campaign that fits the brand to sending it, can find a plugin for that job on the Claude marketplace. The plugin waits for the user's approval before it sends, and its listing says that it improves with each send. It is called Migma, and its page is claude.com/marketplace/plugins/migma.